**Advice on finished work in the Delegation and Diligence lesson**

The Delegation and Diligence lesson of Claude Academy's AI Fluency for Creative Work course lists, among its key takeaways, the instruction to check finished work against your standards. The measure is your own standards, and the thing measured is the completed piece. The advice applies when you delegate to AI, meaning when you assign it part of a creative project.